**Choosing a route from annotated atlas to labeled query**

Extending an existing model with query data while preserving the reference is what scArches offers. Loading a pre-trained model, such as one from Model Hub, is a second route to predicting cell types in a new dataset. A third route is to train a new model on the annotated reference and map the query afterwards. These three routes are the workflow options for label transfer with scANVI, according to the scvi-tools skill in the bio-research plugin of Anthropic's knowledge-work-plugins repository.